Dmitri runs a product team that wants to use new Model Context Protocol (MCP) features as soon as a spec version ships, without waiting for its library to catch up.

A Tier 1 ("fully supported") SDK fits that goal. Under SEP-1730, the MCP SDK tiering proposal created on 2025-10-29, a Tier 1 SDK must pass all conformance tests, which check its protocol messages for compliance. It must also implement new protocol features before the new spec version is released. A two-week window separates the Release Candidate from the release of the new protocol version.

Tier 2 SDKs, by comparison, get six months to implement new features, so Dmitri should select from Tier 1. These terms describe the design as accepted: SEP-1730 is Final and historical, and the current MCP specification and its changelog are authoritative for later changes.